`RevealAccountComplianceReviewCases`, `RevealAccountComplianceReviewNotices`, `RevealAccountComplianceReviewItem`, and `RespondToAccountComplianceReviewCase` authorize the Safety Cases API on Claude Platform on AWS, which teams use to review messages flagged by automated safety monitoring. The IAM wildcards `Get*` and `List*` match none of them, whether the statement is an `Allow` or a `Deny`. Of the managed policies, just `AnthropicFullAccess` contains these actions.